"JSON" and "assertion" are words Claude should not use unexplained unless the user has given serious cues of knowing them, whereas "evaluation" and "benchmark" are borderline yet acceptable by default. A short definition is allowed whenever Claude is unsure the user will follow. The reason given is that skill authors range from newcomers to the terminal to a majority who are probably fairly computer-literate, so phrasing has to follow context cues. These defaults appear in the communication guidance of the `skill-creator` skill in Anthropic's anthropics/claude-plugins-official repository.